A help desk technician at an architecture firm has to say which machines can run Claude inside Word. The firm has Windows desktops, recent MacBooks, and one old iMac that cannot be upgraded past macOS 12.

He checks each machine against the supported builds for Claude for Word, the add-in for Pro, Max, Team, and Enterprise plans. On Windows, it needs Word with a Microsoft 365 subscription, Version 2205, build 15202.10000 or later. On Mac, it needs Word version 16.61, build 22040100 or later, and also macOS 13.3 or later. Word on the web is supported as well. The old iMac falls below macOS 13.3, so its user should work in Word on the web in a current browser instead of the desktop app.